AMD Skills is a plugin listed in the Claude marketplace, at claude.com/marketplace/plugins/amd-skills. It packages AMD's verified Agent Skills as a single plugin, so the skills arrive together in one install. The skills it bundles deal with AMD hardware and performance work, including local AI on Ryzen AI and LLM serving on AMD Instinct GPUs.